At what point does a Java loop answer a tool call that a Claude Managed Agents session has paused? It answers on arrival of the tool-use event itself, whether that is an agent tool call or an MCP tool call, using the event's `id()`. The session-idle handler sends no confirmations. When the Anthropic Java SDK's beta stream delivers an idle event that says the session is waiting on the client, the loop simply reads on. That stop reason is `requires_action`.

```java
if (event.isSessionStatusIdle()) {
    // no confirmations here; requires_action means keep streaming
    if (!event.asSessionStatusIdle().stopReason().isRequiresAction()) break;
}
```